A laptop running a genealogy hobbyist's script goes to sleep every night. The script transcribes old letters through one live call after another, and each interruption forces him to work out where it stopped. He wants to hand over the whole pile, close the lid, and come back later.

The Message Batches API suits this. He submits all the Messages requests together at `/v1/messages/batches`, and they are processed asynchronously, each one independently. The service stores both inputs and outputs on the server until the batch completes and its results are retrieved, because asynchronous processing requires that storage. The letters wait there for processing, and the transcriptions wait there for pickup.

He needs to retrieve them within 29 days of batch creation. The same storage is why batch processing is not eligible for zero data retention.